**How do I see which model my tool runner is using, or how long the conversation has gotten?**

Read `runner.params`. In the Anthropic TypeScript SDK, the `BetaToolRunner` that you get from `anthropic.beta.messages.toolRunner(...)` (a beta helper) has a `params` property with the current conversation parameters. The model name is in `runner.params.model`, and the message history is in `runner.params.messages`, so its length gives the message count.

```ts
console.log('Current model:', runner.params.model);
console.log('Message count:', runner.params.messages.length);
```

Access through `params` is read-only, so use it for inspecting and logging rather than for editing the conversation. To append messages to the history, call `runner.pushMessages()` instead.